**Why extra angles go in as images rather than words**

Text descriptions force nano-banana-2 or Seedance 2.0 R2V (reference-to-video) to guess, and the guess almost always produces details that differ from what the user actually has. That is the reasoning the QuickDesign skill gives for treating a prose substitute as a regression. So when someone supplies front, top and detail photos of a product, two outfits of an actor, or two angles of a setting, Claude is told to attach all of them with `--reference-image`. The skill's multi-reference pattern document marks this instruction as a hard rule.